**The four asset-comps waypoint files**

The asset-comps skill in Anthropic's anthropics/life-sciences repository defines four waypoint files, which together hold its resumable state:

- `progress.json` handles loop control.
- `enumeration.json` belongs to Phase 1 and lists all competitors found.
- `findings.json` belongs to Phase 2 and accumulates research findings.
- `competitive_map.md` belongs to Phase 3 and is the final output.

The Markdown structure of `competitive_map.md` is specified in a separate file, `references/03-synthesis.md`.